An HR systems manager who also administers Claude Enterprise gets asked, "Who are our top spenders, and is that changing?" She'd rather ask the question directly than click through dashboard panels.

Analytics chat lets her do exactly that. She types a plain-language question about the organization's usage, such as "who are our top spenders" or "what's our seat utilization rate", and Claude returns a chart with a short written summary. She can follow up to refine, drill in or pivot without starting over, which suits both a specific question and back-and-forth exploration of trends.

Results cover the last 30 days by default, so to see a different period she names the range in her question. The data refreshes daily, so it won't reflect activity from minutes ago.